**Telling users which usage limit they hit**

Users of Hana's writing tool, built on the Claude Agent SDK for TypeScript, see one generic "limit reached" banner. Some of them need credits, while others have used up a weekly allowance for one model and want to know when it resets.

`SDKRateLimitInfo`, the SDK's type for rate-limit details, helps her separate these cases. Version 0.3.181 added `errorCode`, `canUserPurchaseCredits` and `hasChargeableSavedPaymentMethod` to it for detecting credits-required rate limits.

Version 0.3.191 added two items for per-model weekly limits. `SDKRateLimitInfo.rateLimitType` gained the value `seven_day_overage_included`, and the usage response gained a `model_scoped` array of per-model weekly limit windows with utilization and reset times.

Hana checks the three 0.3.181 fields to decide when to show a message about credits. She reads `model_scoped` to show how much of each model's weekly window is used and when it resets.